Priya maintains an internal help desk bot on the Claude API. Its three tools never change, but its system prompt differs for each department. She wants to reuse Claude's work on the tools and wonders whether the varying instructions will spoil that.

The answer lies in how Claude orders a request. It processes the components in a fixed sequence: tools first, then the system prompt, then messages. Prompt caching stores the work up to and including a cache breakpoint, so this order decides what a breakpoint covers. Priya sets `cache_control` to `{"type": "ephemeral"}` on the third and last tool. That breakpoint covers Tools 1 to 3 and comes before the system prompt and messages, so a different department prompt leaves the cached content identical. A breakpoint on the system prompt would include the tools ahead of it as well as the changing prompt itself.